Decision guide: is Sentry's MCP and Claude Code webinar relevant to you?

The on-demand claude.com webinar "Building with MCP and Claude Code: Sentry's 0 to 1 Story" names two audiences: people who are just getting started with Claude Code, and people who want to scale an implementation of Model Context Protocol (MCP). The situations below match parts of the session to what a viewer might need.

If you are new to Claude Code, the most direct material is the part on workflows. It presents practical use cases for Claude Code in professional development environments, starting with automated code review and extending to complex refactoring.

If you already work with MCP and want to grow that work, look at the live demonstrations, which show how Sentry uses Model Context Protocol with Claude in the solutions that the company built.

If you have to plan a rollout, the account from Sentry co-founder David Cramer fits best. He follows Sentry's path from prototype to production and explains how decisions were made, which architecture was chosen and how the team came to adopt the tools. He also covers the obstacles Sentry faced and the effect on productivity and code quality.

If your interest is scaling agentic AI across an organization, the webinar includes a Q&A on that subject. Its answers come from two sides: a customer practitioner and Anthropic's Applied AI team.